Delegation is one of the four competencies in the 4D framework, alongside Description, Discernment, and Diligence. In the Claude Academy course "AI Fluency: Framework and foundations," learners are taught to make strategic Delegation decisions when working with AI. Three elements support those decisions: Problem Awareness, Platform Awareness, and Task Delegation.